Sofia owns her hospital supplier's Claude organization, on the Enterprise plan, and wants Ben to run Claude in Slack. Ben currently has the built-in Admin role, which changes how she builds his new one.

She creates a custom role with the **Claude Tag Admin** permission, which allows administering Claude Tag without the Owner role:

1. Go to **Organization settings > Roles**, select **Add role**, and name it.
2. On the **Admin permissions** tab, set **Claude Tag Admin**, under **Product controls**, to **Can manage**.
3. Under **Admin controls**, set **User Management** to **Can manage** and **Analytics** to **Can view**. This step is for members who are Admins today, because changing Ben's role type to **Custom** takes him off the built-in Admin role.
4. Leave the **Capabilities** and **Connectors** tabs as they are, then select **Save**.

The role still has to be assigned through a group, and Ben's role changed to **Custom**.